A subtitle translation service on Claude Opus 5 has two admin settings: one turns the model's reasoning off, and the other picks how hard the model works. Most combinations run fine, but jobs with reasoning off and the two highest work levels fail with HTTP 400.

Claude Opus 5 ties these settings together. In the Anthropic PHP SDK, extended thinking is switched off with this argument:

```php
thinking: ['type' => 'disabled'],
```

Claude Opus 5 accepts it only when effort, set through the `outputConfig:` argument, is `high` or lower. Pairing it with `xhigh` or `max` returns a 400. The developer can block those two combinations in the admin form. A job without thinking stays at `high` or below; `high` is the Claude Opus 5 default. A job at `xhigh` or `max` omits `thinking:` and runs adaptive thinking, in which Claude decides when and how much to think.